Government engineers who need a coding tool whose sign-in and inference pass through a FedRAMP High boundary (FedRAMP is a certification for cloud services) can find one in the Desktop app of Claude for Government. Anthropic added it to that app, and both the login step and the model's inference are routed through the boundary. The tool is Claude Code.